On its last check, the fastest setup for a pharmacy stock lookup assistant on the Claude API scored below the quality bar that the team wrote down beforehand. It had cleared that bar in earlier runs, and someone suggests shipping it anyway.

A measured latency search, the staged comparison of many changes on an eval, handles this by replacement. When a chosen result fails the quality bar in the final re-run, or breaks the limit set on a second wait besides the one being optimized, it loses its place. The team takes the next configuration in the result's tied set, or else the next eligible one: a configuration that clears the bar, holds any second-wait limit and sits within the cost limit. That substitute is then re-run itself, so the lookup assistant's reported numbers describe a setup measured in a fresh pass.